**A tidy-up function in a veterinary booking assistant**

To keep stored conversations neat, the developer of a veterinary clinic's booking assistant wrote a filter that saves only visible text and tool activity before the next request to the Claude API. Now the team is adding adaptive thinking to the same loop, which calls an appointment-calendar tool, and a reviewer asks whether the filter can stay as it is.

It needs another look. With thinking in use, there are thinking blocks, the blocks that hold Claude's reasoning, and passing them back correctly is part of combining adaptive thinking with tool calls. The filter was written with no such blocks in mind.

Anthropic's cookbook "Use thinking with tools" treats the two together: adaptive thinking with one or several tool calls, and the correct return of thinking blocks. The developer should check the filter against it before shipping.